A university IT group runs three internal tool servers for a student help bot: course catalog, room booking and library search. One developer has begun writing a small gateway to decrypt incoming requests, decide which server each belongs to, and refuse to forward anything to unexpected addresses.

With MCP tunnels on Claude Platform, a research preview on the Claude API, that job belongs to the proxy. The proxy is Anthropic's routing component, and it runs inside the university's network alongside cloudflared, Cloudflare's tunnel connector. It does three things. It terminates inner TLS, the encryption layer that runs from Anthropic's back end to the proxy. It validates that upstream IP addresses fall within an allowed range. It then uses the request's hostname to route it to the correct upstream Model Context Protocol (MCP) server, so catalog calls and booking calls each land at the right place.